The web tools setting on a self-hosted Claude Managed Agents server affects agents in two different ways until you set it up. An agent with the default toolset still runs, only without web tools, and no error tells you so. An agent that names a web tool and leaves that tool on can't be saved at all. Web tools also depend on the server's inference provider.